**Q: My MCP client sends `"elicitation": {}` in its capabilities. I assumed an empty object meant "anything goes," so servers can send me URLs to open too, right?**

An empty object declares form mode only. In Model Context Protocol (MCP) version 2026-07-28, elicitation lets servers request input from the user in form mode (the client collects structured data) or URL mode (the user opens a URL). Clients declare the modes they support in the `elicitation` capability of each request, and servers must not use any other mode.

Form mode only:

```json
"io.modelcontextprotocol/clientCapabilities": {
  "elicitation": {}
}
```

Both modes:

```json
"io.modelcontextprotocol/clientCapabilities": {
  "elicitation": { "form": {}, "url": {} }
}
```

With your current declaration, a server must not send a URL mode request. The declaration goes with each request, so include it every time.